# Decision guide: which Claude Code 2.1.299 switch turns off what

Claude Code 2.1.299 (October 14, 2026) introduced or relied on several switches that remove a behavior. Match the need to the switch.

**You want Claude to read mentioned files itself.** Choose the `CLAUDE_CODE_DISABLE_FILE_MENTIONS` environment variable, added in this release. With it, an `@` file mention passed Claude the file's path and not its contents, leaving Claude to open the file with its file tools.

**You do not want the attribution block.** The release added a field to that block in Claude Code sessions running behind a Claude apps gateway. This setting removes the block:

```
CLAUDE_CODE_ATTRIBUTION_HEADER=0
```

Placement matters for Claude Desktop's Code tab, which gained support for turning the block off in the same release. There the variable belongs in the `env` of the Claude apps gateway's `code` policy.

**You want to opt out of the newer MCP protocol negotiation.** Cloud session and Remote Control MCP connectors were changed to negotiate protocol version 2026-07-28 by default on installs that fetch no flags. Opt out with:

```
MCP_PROTOCOL_NEGOTIATION=legacy
```

**You want a built-in tool kept out of plugin evals.** `claude plugin eval` received two ways to do this. `--disallow-tools` is a command-line flag, and `disallowed_tools` is a field on an eval case. Either keeps specific built-in tools, such as Agent, out of eval runs.

| Need | Switch | Kind |
|---|---|---|
| Paths in place of file contents | `CLAUDE_CODE_DISABLE_FILE_MENTIONS` | Environment variable |
| No attribution block | `CLAUDE_CODE_ATTRIBUTION_HEADER=0` | Environment variable |
| Opt out of 2026-07-28 negotiation | `MCP_PROTOCOL_NEGOTIATION=legacy` | Variable |
| No Agent tool in evals | `--disallow-tools`, `disallowed_tools` | Flag, case field |